For a greeting-card generator, a developer wants three bounds: a font size from 8 to 72, no more than four stickers, and a message under 120 characters. He writes all three into the JSON schema he sends to the Claude API.

Structured outputs, which shape Claude's reply to a schema, treat these three cases differently. Numerical constraints such as `minimum`, `maximum` and `multipleOf` return a 400 error, so the font bounds must leave the schema. For arrays, `minItems` of 0 or 1 is the only supported constraint, so a cap on stickers also returns a 400 error. The message limit is the quiet one: `minLength` and `maxLength` are accepted but never enforced. His own code therefore has to measure the message, and it is also where the font and sticker bounds get checked. Some rules and limits aren't the same on Claude 5.5 and earlier models.